**ACH bank transfers for Anthropic API accounts**

ACH bank transfer is a payment method that Anthropic accepts for API accounts on monthly invoicing. It is offered in addition to credit cards and debit cards, which are accepted for all Claude purchases. The condition has two parts: the account is an API account, and it is on monthly invoicing. Third-party payment processors such as PayPal or Venmo are not accepted by Anthropic.